Priya coordinates events at a trade association and shares a Slack planning channel with two freelance designers. She mentioned `@Claude` to draft a run-of-show and got no draft, only a notice beginning "Claude doesn't respond in channels that include guests." She assumed the app was broken.

Nothing has failed. Claude Tag, which is Claude working in Slack channels and DMs, posts that notice when two conditions hold together: the channel has at least one Slack guest account, and the organization restricts Claude in channels that include guests. That restriction is the default, so nobody had to switch it on. The freelancers joined as guests, and a single guest is enough to trigger the notice. The notice itself names two ways forward: remove the guests from the channel, or have a claude.ai organization owner allow Claude to work there.